The Claude bill for a research tool jumped, and its developer can't tell whether text processing, web lookups or running code drove the increase.

The Claude API's beta Get Cost By Dimension endpoint separates these. `group_by[]=cost_type` returns one row per cost component: tokens, web search, code execution, and `session_usage`, which is Claude Managed Agents session time. `group_by[]=token_type` returns one row per token type, each with `cost_type: "tokens"`. Combining both returns the per-token-type rows plus the web-search, code-execution and session-usage rows:

```
GET /v1/organizations/analytics/cost?starting_at=2026-04-01T00:00:00Z&group_by[]=cost_type&group_by[]=token_type
```

Neither dimension counts toward `limit`, the number of rows per page, so the returned `data` can hold more rows than `limit`. His parsing code shouldn't assume that `limit` is a maximum.